A wildcard `subject_prefix`, meaning one whose value ends in `*`, opens an Anthropic federation rule to Google service accounts the developer does not control. Under Workload Identity Federation (WIF), the rule decides which Google identity tokens can be exchanged for Claude API access tokens. Google's `sub` claim is an opaque numeric unique ID without a stable prefix, so the trailing `*` matches arbitrary service accounts across every Google Cloud project. Any of those accounts could then obtain a federated Anthropic token. The fix is to drop `subject_prefix` and match the complete ID through `claims.sub`.